Scheduling code at a recruiting agency is scattered across files, and the engineer who inherited it wants one place to book, move, cancel and review Zoom interviews.

The partner-built Zoom plugin (anthropics/knowledge-work-plugins) offers a `MeetingManager` example class whose constructor takes an access token. Its `createScheduledMeeting` method books a meeting, and `updateMeetingTime` updates only `start_time`. The `cancelMeeting` method deletes the meeting with a `schedule_for_reminder: true` option meant to send a cancellation email. The `getUpcomingMeetings` method lists all meetings and keeps those whose `start_time` is later than now.

```javascript
const manager = new MeetingManager(accessToken);
const meeting = await manager.createScheduledMeeting(
  'Team Standup',
  '2025-03-15T10:00:00Z',
  30
);
await manager.updateMeetingTime(meeting.id, '2025-03-15T14:00:00Z');
const upcoming = await manager.getUpcomingMeetings();
await manager.cancelMeeting(meeting.id);
```

The class's helper methods are stubs to fill in. The plugin's standalone `deleteMeeting` function reads `options.scheduleForReminder`, so the option names need aligning when it is reused.